**Block requests that mint new credentials, in Claude Tag**

**Block requests that mint new credentials** is a setting on Google Cloud identities in Claude Tag's federated agent access, and it is on by default. While it is on, Agent Proxy refuses requests to Google's credential-minting and credential-delivering endpoints, including over gRPC. The refusal happens before the request reaches Google, whatever IAM would allow. The block is best effort and doesn't replace least-privilege IAM.